# A tour of the `computer-use-demo` directory

New team members who need to understand Claude's computer use tool can read a complete working example in the `computer-use-demo` directory of github.com/anthropics/claude-quickstarts. This is Anthropic's computer use reference implementation, and it has four pieces.

| Piece | Location | Role |
|---|---|---|
| Containerized environment | `Dockerfile` | Defines a container suitable for computer use |
| Computer use tools | `computer_use_demo/tools` | Implements the actions that Claude requests |
| Agent loop | `computer_use_demo/loop.py` | Calls the Claude API and runs the tools |
| Web interface | Part of the demo | Front end for the container, loop and tools |

**The container.** Everything in the computing environment runs inside Docker, a choice made for security and isolation. Port mappings make it possible to watch the environment and interact with it.

**The tools.** Tool implementations are the integration code that turns an abstract request from Claude, such as "take screenshot" or "move mouse", into a real operation on the virtual desktop.

**The loop.** An agent loop is the program that relays Claude's actions to the environment and brings screenshots, command outputs and other results back to Claude. `loop.py` is the file to read to see the tools and the API calls joined together.

**The web interface.** This is where the tool version gets chosen. Running `computer_toolset_20260801` takes two steps in order: pick a model that supports the toolset, such as `claude-opus-5-6`, and then select the toolset under **Tool Versions** in the sidebar. Claude Opus 4.7, Claude Opus 4.6, Claude Sonnet 4.6 and Claude Opus 4.5 are not candidates, because they support computer use only through the `computer_20251124` tool version, which requires a beta header.